The `diagnostics` field and the `usage.cache_read_input_tokens` count on a Claude Messages API response answer two separate questions. `diagnostics` comes from cache diagnostics, which compares a request with the earlier one named in `diagnostics.previous_message_id`, and it reports whether the request changed. The usage count reports whether the prompt cache was actually hit. The comparison concerns request structure and is independent of the cache outcome, so a developer tracing a cache miss reads both values side by side to decide where the cause lies.